The `anthropic.SessionToolRunnerOptions` struct configures the Go SDK's session tool runner, which executes allowed custom tool calls for a Claude Managed Agents session. Its `Tools` field is a `[]anthropic.BetaTool`; each entry is made with `toolrunner.NewBetaToolFromJSONSchema` and is named exactly as the tool is named on the agent. Its `MaxIdle` field takes a pointer, and a pointer to a zero duration means no idle timeout.

```go
anthropic.SessionToolRunnerOptions{
    Tools:   []anthropic.BetaTool{runTests},
    MaxIdle: anthropic.Ptr(time.Duration(0)),
}
```